# Code review: handling a marketplace validation report in Python

This function reads the parsed JSON report from the Validate Plugin Marketplace Archive endpoint of the Claude Plugins API (Claude Enterprise organizations only, excluding those with HIPAA readiness enabled).

```python
def should_retry(report):
    for e in report["plugin_errors"]:
        if "timeout" in e["error"]:
            return True
    return False
```

**It branches on prose.** Each `plugin_errors` entry is a plugin that synchronization would skip entirely, with `name`, `error` (the reason) and `error_code`. Branch on the stable `error_code`.

**It ignores whole-archive failures.** `manifest_error` is set when nothing could be validated: the archive was unreadable, or `marketplace.json` is missing, malformed or over a limit. Its identifier, `manifest_error_code`, is null when `manifest_error` is null.

**It needs two retry lists.** They overlap but differ:

```python
SHARED = {
    "marketplace_host_rate_limited",
    "marketplace_host_server_error",
    "marketplace_host_timeout",
    "marketplace_host_unreachable",
    "marketplace_repo_access_denied",
}
MANIFEST_RETRY = SHARED | {
    "marketplace_validate_deadline_exceeded",
    "marketplace_validate_network_error",
}
PLUGIN_RETRY = SHARED | {"marketplace_sync_transient_fetch_budget_exhausted"}

def should_retry(report):
    for p in report["plugin_warnings"]:
        for w in p["warnings"]:
            print(p["name"], w["error_code"], w["message"])
    if report["manifest_error_code"] in MANIFEST_RETRY:
        return True
    return any(e["error_code"] in PLUGIN_RETRY
               for e in report["plugin_errors"])
```

Codes in these sets mean sending the same request again later. Any other code usually means something to fix, described by `manifest_error` or `error`, and more codes may be added. Cap the retries in the caller, because `marketplace_validate_deadline_exceeded` can recur when plugin sources outside the marketplace are too many or too large.

The revision also prints `plugin_warnings`, which has one entry per plugin with warnings. Each warning's `message` says what it concerns, such as what would be left out and why, and what to do, if anything. Warning codes are stable identifiers, and that list may also grow.